**Q: I'm triggering a deployment from Go code and assigning the result to my `*anthropic.BetaManagedAgentsDeployment` variable. I get a type mismatch. What does the call return?**

It returns a deployment run, which is a different type. In the Anthropic Go SDK (anthropic-sdk-go), the beta method `client.Beta.Deployments.Run` gives back `*anthropic.BetaManagedAgentsDeploymentRun` and an error, rather than the deployment object that `Pause`, `Unpause` and `Archive` return.

```go
var run *anthropic.BetaManagedAgentsDeploymentRun
run, err := client.Beta.Deployments.Run(ctx, deploymentID, anthropic.BetaDeploymentRunParams{})
```

The arguments are a context, the deployment ID, and an `anthropic.BetaDeploymentRunParams` value, and the request is `POST /v1/deployments/{deployment_id}/run`. When you need the deployment itself, fetch it with `client.Beta.Deployments.Get`.